A junior developer at an insurance call center is building a tool that support agents will open inside Zoom, and he is unsure what his startup code should do first. What he is building is a Contact Center app running in the Zoom Client. The Zoom plugin, a partner-built Claude plugin in Anthropic's knowledge-work-plugins repository, gives the order in its Contact Center web reference, "Web Lifecycle and Event Model":

1. Configure SDK capabilities.
2. Read the running context.
3. Read the engagement context and status.
4. Subscribe to events: `onEngagementContextChange`, `onEngagementStatusChange` and, optionally, variable change events.
5. Maintain engagement-scoped state, meaning data kept separately for each engagement.

In this order the app reads the current context and status before it listens for changes to them. For the fifth step, the same reference says to key all session data by `engagementId`.